**Decision guide: choosing a Claude Enterprise usage and cost tool**

Claude Enterprise offers several routes to usage and cost information. This guide matches each need to a tool, as Anthropic described the tools on July 2, 2026.

**You want cost next to output, by team or by person.** Open the admin analytics dashboard. It shows usage and cost by group and by user, and it places artifacts created, files edited, and skills and connectors used directly next to their cost. Filtering by the SCIM groups that IT already manages makes the view match your org chart.

**You want to know how developers are using Claude Code.** The admin console has two Claude Code tabs, one for value and one for usage. Choose the usage tab for organization-wide active developers, session counts and top commands. It refreshes daily.

**You have a question and need a chart for stakeholders.** Ask analytics chat in plain language, for example "Where are we getting the most value per seat?" or "Which teams doubled their Claude usage this month?" Claude returns charts that you can export and share.

**Finance or IT wants Claude data beside other cloud and AI spend.** Use the Analytics API, which supplies usage and cost data programmatically to tools already in place, such as Datadog Cloud Cost Management and CloudZero. It filters by date range, team, product or model.

**You manage limits across many groups.** Turn to the Admin API, which moves cost-control workflows into scripts. It lets you automate increase-request reviews, find members near their spend limit and flag usage that is changing rapidly, all at scale.